A market research agent should wind down after roughly three million tokens. Its developer wants it to hand in findings at that point. With threshold compaction (beta on the Claude Messages API), which summarizes older context at a token threshold, each pause can be counted and multiplied by the threshold to estimate usage. In Python:

```python
client = anthropic.Anthropic()
messages = [{"role": "user", "content": "Survey the e-bike market"}]
TRIGGER_THRESHOLD = 100_000
TOTAL_TOKEN_BUDGET = 3_000_000
n_compactions = 0

response = client.beta.messages.create(
    betas=["compact-2026-01-12"],
    model="claude-opus-5-6",
    max_tokens=16000,
    messages=messages,
    context_management={
        "edits": [
            {
                "type": "compact_20260112",
                "trigger": {"type": "input_tokens", "value": TRIGGER_THRESHOLD},
                "pause_after_compaction": True,
            }
        ]
    },
)

if response.stop_reason == "compaction":
    n_compactions += 1
    messages.append({"role": "assistant", "content": response.content})
    if n_compactions * TRIGGER_THRESHOLD >= TOTAL_TOKEN_BUDGET:
        messages.append(
            {
                "role": "user",
                "content": "Please wrap up your current work and summarize the final state.",
            }
        )
```

With these numbers, the wrap-up message is added at the thirtieth compaction. The stop reason is `refusal` when safeguards block the summary, and this check misses that pause.